**Keeping Claude's tickets within two Linear teams**

At a game studio, producer Kenji wants Claude to file tickets for the QA and Tools teams only. The art team has carefully groomed projects and doesn't want new items appearing there. Kenji clicks through Claude's admin settings looking for a list of projects to tick.

He won't find one there. With Claude Tag's Linear connector, the only place to limit which projects Claude can write to is Linear itself. The control is the scope of the Linear API key that the connector uses.

Kenji should scope the key to specific Linear teams at the moment he creates it, choosing QA and Tools. The key is a personal API key made from a dedicated Linear seat for Claude. He then enters it in the **Claude's API key** field when adding Linear under **Organization settings > Claude Tag > Claude's connectors**.